# Approval controls for Microsoft 365 changes in the Claude apps

After the Microsoft 365 connector is connected, Claude searches and reads without asking by default. Changes, such as sending mail or updating a file, are governed by three settings, and a user who wants to approve each change should check them all before requesting one.

**Permission mode** appears in some message boxes. In Claude for iOS and Android it is found by selecting **+**. The option that preserves approval is **Manual**, sometimes labeled **Manually approve**. New conversations can begin in **Auto**, where Claude can run a tool marked **Needs approval** without asking unless an automated check flags the action as risky. The check can miss risky actions. Choosing **Skip all approvals** in Cowork gives up even that check.

**Tool permissions** belong to the connector. They are reached by opening claude.ai/customize/connectors/yours and selecting **Microsoft 365**. Tools that make changes should be set to **Needs approval**, and **Blocked** turns a tool off. **Always allow**, where it can be chosen, lets Claude use the tool without asking until **Needs approval** is selected again.

**Scheduled tasks** each carry an approval mode of their own, which should be **Manual** for a task that uses Microsoft 365. Answering a prompt with **Allow for all scheduled runs** lets later runs use the tool without asking. Reversing this means opening the task, setting it to **Manual**, and removing any approval listed under **Always allowed**.

When the message box offers **Chat** and **Cowork**, a conversation begun in **Chat** has no **Permission mode**. There, Claude follows the connector's **Tool permissions**.